**When `expected_content_sha256` does not match (Amazon Bedrock)**

`expected_content_sha256` is the query parameter that makes a Delete a Memory request conditional. Delete a Memory is a beta endpoint of the Claude API on Amazon Bedrock that removes a memory from a memory store. If the hash in the parameter differs from the memory's current `content_sha256`, the request fails with HTTP status 409. In that case nothing is deleted, and the memory remains in its store.